One Dockerfile can accept any version of Zoom's Linux Meeting SDK if it refers to the archive by a wildcard:

```dockerfile
COPY zoom-meeting-sdk-linux_*.tar.gz /tmp/
RUN cd /tmp && tar xzf zoom-meeting-sdk-linux_*.tar.gz
```

Before those lines, the builder stage starts from `ubuntu:22.04` and installs seven packages: `build-essential`, `cmake`, `libx11-xcb1`, `libxcb-xfixes0`, `libxcb-shape0`, `libglib2.0-dev` and `libcurl4-openssl-dev`. After them, it compiles the bot with `cmake -B build && cd build && make`. The partner-built Zoom plugin in anthropics/knowledge-work-plugins presents this as its version-flexible multi-stage build for meeting bots.